**Plugin `source` pointing at another repository (git-hosted marketplace)**

A plugin's `source` in `marketplace.json` tells Claude Desktop on 3P where to get the plugin. In a git-hosted plugin marketplace, it can point at a different git repository, provided that repository is on the marketplace's own git host, `github.com`, `gitlab.com`, or `bitbucket.org`. When the organization doesn't control the other repository, the administrator should give the `source` a full commit SHA in its `sha` field.